Five paper chunks, merged into one string, are what the Claude agent gets per search in the March 14, 2024 Claude Cookbook Python notebook on RAG (retrieval-augmented generation) with LangChain v1. The count comes from `top_k=5`, and the chunk text is available because of `include_metadata=True` in the Pinecone call `out = index.query(vector=xq, top_k=5, include_metadata=True)` (pinecone-client 3.1.0). The query vector is made by the Voyage AI embedding object as `xq = embed.embed_query(query)`. The matches are combined with `"\n\n".join([x["metadata"]["text"] for x in out["matches"]])`. Together these lines form the body of the tool `arxiv_search`.